During a lull in a conversation on Claude Fable 5.2, Claude Fable 5.1, Claude Mythos 5.2 or Claude Mythos 5.1, an application can stop its 5-minute cache entry from expiring. Just ahead of expiry, it sends the last request again and asks for zero output, paying for one inexpensive cache read while the timer resets. This is the Claude API's keep-alive technique, done with `max_tokens: 0`. The value is rejected if the request streams (`stream: true`), uses structured outputs, or runs in Message Batches.